**Q: We only want the normal Zoom recording and transcript once the call is over. Am I right that cloud recording fits better than raw capture from a bot?**

Yes. The Zoom plugin's meeting-bots guide separates two requirements. For Zoom-hosted MP4, M4A or transcript files after the meeting ends, the correct path is cloud recording settings plus webhooks plus the recordings REST API. Raw recording with the Meeting SDK for Linux is the correct path for a different need: audio and video files that the bot itself owns, or AI processing in real time. Wanting Zoom's finished files after the call puts you on the cloud recording path.